The Zoom plugin is a partner-built Claude plugin in the anthropics/knowledge-work-plugins GitHub repository. Among its Meeting SDK materials is a React Native example titled "Join Meeting Pattern". It has three steps: import `useZoom` from `@zoom/meetingsdk-react-native`, call it to obtain the SDK object, and await `joinMeeting` on that object.

```tsx
import { useZoom } from '@zoom/meetingsdk-react-native';

const zoom = useZoom();

await zoom.joinMeeting({
  userName: 'participant-name',
  meetingNumber: '123456789',
  password: 'meeting-password',
  userType: 1,
});
```